A freelance developer ships the same spreadsheet-formula helper to two clients, each calling the Claude API under its own organization. She adds short progress lines that appear while Claude reasons. One client sees them, and the other gets a 400 error on every call.

The failing client's organization is HIPAA-enabled. The progress lines come from thinking titles, a Messages API beta that streams short status lines during thinking, and that feature is not eligible for HIPAA. Any request from a HIPAA-enabled organization that carries the `thinking-display-titles-2026-12-01` beta header returns a 400 error.

Because the header itself triggers the rejection, changing only the display setting does not help. For that client she removes the header and also sets `thinking.display` to a value other than `"titles"`, since `"titles"` without the header returns a 400 error too. The other client's build stays as it is.